# Code review: a Bash status line for Claude Code on Windows

The author has Git Bash installed, so Claude Code can run a Bash script directly with `"command": "~/.claude/statusline.sh"` in the `statusLine` setting. The script reads JSON session data on stdin, and its output fills the bar at the bottom of Claude Code. The line that builds `$link`, a clickable link made of OSC 8 escape sequences, is omitted here.

```bash
#!/usr/bin/env bash
input=$(cat)
cwd=$(echo "$input" | grep -o '"cwd":"[^"]*"' | cut -d'"' -f4)
model=$(echo "$input" | grep -o '"display_name":"[^"]*"' | cut -d'"' -f4)
changes=$(git status)
echo -e "$cwd [$model] $changes $link"
```

**Field extraction.** Pulling values with `grep` and `cut` is fine.

**Length.** The bar has limited width, and long output may be truncated or wrap awkwardly. Printing the full path and the entire `git status` text is too much. Use `dirname="${cwd##*[/\\]}"` to keep only the folder name.

**Speed.** This script runs frequently during active sessions, so calling `git status` every time can cause lag. Cache the git result in a temp file named with `session_id`, and refresh it every 5 seconds.

**Escapes.** The author reports literal text like `\e]8;;` in the bar. Replace `echo -e` with `printf '%b'`, which handles escapes more reliably.

**Testing.** Pipe mock JSON into the script before relying on it:

```bash
echo '{"model":{"display_name":"Opus"},"workspace":{"current_dir":"/home/user/project"},"context_window":{"used_percentage":25},"session_id":"test-session-abc"}' | ./statusline.sh
```

That payload has no `cwd` key, so add one to exercise the folder name in this script.